**Getting last week's Slack activity sorted by subject**

*Back from a week off. I'd rather see what I missed organized by subject than scroll through it all. Can Claude Tag do that?*

It can, if you name the grouping in your request. Paste this in a Slack channel that Claude is in:

```text
@Claude summarize what I missed last week, grouped by topic.
```

Two phrases shape the result: "last week" sets the period, and "grouped by topic" tells Claude Tag how to organize the summary. Bounds like these bring the recap back in a form you can check. The summary is a one-off, returned once, and it is posted in the thread where Claude also reports progress. Slack history is all it uses, so the channel needs no connections.